A developer who has edited a plugin may want to know, ahead of release, whether the edit improved it or made it worse. The claude.com changelog names this as the reason for a Claude Code plugin testing command, saying that "you can now tell whether a change made a plugin better or worse before you ship it." The command it describes is `claude plugin eval`, which scores a plugin by running its eval suite.